**What value of `thinking.type` stops Claude Sonnet 5.6 from thinking? On Claude Sonnet 5.5 I send `"between_tools"`.**

There is no such value. Claude Sonnet 5.6 always thinks, so neither `"between_tools"` nor `"disabled"` turns its thinking off, and Messages API code that turns off thinking fails on a model that always thinks. The `"between_tools"` value belongs to Claude Sonnet 5.5, at `high` effort or lower.

When you move to Claude Sonnet 5.6 from a setup with thinking off, remove the setting that turns off thinking and start at `low` effort. Lower effort gives faster and cheaper responses, and Claude can still think about the occasional hard request.